**Q: I was told the only way to get Claude prompts into our compliance archive is Anthropic's Compliance API. True?**

That is one of two routes. Under the control "Everything is recorded," Anthropic's guide "The AI investment firm" says prompts and responses go to the firm's compliance archive either through the firm's own cloud logging or through Anthropic's Compliance API.

The Compliance API route has a condition: the guide notes that it is on Enterprise plans. Both sides of the exchange are archived, meaning the prompts sent to Claude and the responses that come back.